# How to upgrade the Anthropic Ruby SDK from 1.15.0 to 1.30.0

These steps cover the changes that a Ruby application meets between the November 2025 and April 2026 releases of the Anthropic Ruby SDK.

1. **Move the message format to `output_config`.** Version 1.15.0 (2025-11-14) supported the structured outputs beta. Version 1.17.0 (2026-01-29) added Structured Outputs in the Messages API and migrated to sending the format in `output_config` instead of `output_format`. Search the codebase for `output_format` and review every match.

2. **Look for haiku-3.** It was deprecated in 1.23.0 (2026-02-19). The SDK has dropped deprecated models before: 1.3.0 (2025-07-28) removed older ones.

3. **Consider automatic caching.** The same 1.23.0 release added top-level cache control, described as automatic caching. The 1 hour TTL (time to live) for cache control needs no upgrade, because it had been generally available since 1.7.0 (2025-08-13).

4. **Identify errors by type.** From 1.26.0 (2026-03-31), `APIStatusError` carries a `.type` field for uniform error identification:

   ```ruby
   # error is an APIStatusError
   error.type
   ```

5. **Read `stop_details`.** Message responses gained this structured field in 1.27.0 (2026-04-01).

6. **Revisit Amazon Bedrock access, if the application uses it.** Authentication with a Bedrock API key came in 1.27.0, and the Bedrock Mantle client was created in 1.30.0 (2026-04-07). The change that made the Mantle client use the auth header came after this target version, in 1.34.0 (2026-04-14).